**The no-pattern case in preserved thinking diagnostics**

"No pattern" describes a dropped `thinking` block or a 400 from the Claude API on a request pair where nothing the client sent differs. Two observations establish it: the diff between the requests shows no change, and the digests match. With both confirmed, the harness (the application code that builds and replays requests) is not at fault. The step to take is to report the request id to Anthropic.